Consider two Claude Managed Agents agents: one whose described job is searching the web and reading the pages it finds, and one built as a general-purpose or open-ended helper. Only the first should have `web_search` and `web_fetch` enabled, because its stated work needs the web; the second leaves them off. The switch is made per tool, with `name` and `enabled` entries in the `configs` list of `agent_toolset_20260401`. In Python, the first agent's toolset would be:

```python
{
    "type": "agent_toolset_20260401",
    "default_config": {"enabled": True, "permission_policy": {"type": "auto"}},
    "configs": [
        {"name": "web_fetch", "enabled": True},
        {"name": "web_search", "enabled": True},
    ],
}
```